SlickTrip, the flight, hotel and seat price-alert plugin in the Claude marketplace, asks for an account when a user connects it to Claude. The SlickTrip account is free, and the user can sign in with Google, Apple or email. After that connection step, search, alerts and saved lists all work right inside Claude.